**Q: I've negotiated plenty of SaaS deals, but AI drafting and summarization products are newer to me. What does the claude-for-legal review cover on outputs and regulatory exposure?**

The saas-msa-review skill in Anthropic's commercial-legal plugin gives each its own step. For products that generate AI output, such as drafting, summarization or analysis, it asks who owns the outputs and whether the vendor can use them as training examples. It also checks the subprocessor list and data flow, where customer data sent to a third-party LLM (OpenAI, Anthropic, Google) would show up. The regulatory step asks whether the vendor's AI use of your data creates exposure for you, citing EU AI Act deployer obligations, FTC §5 undisclosed data-sharing exposure (*FTC v. Humor Rainbow/OkCupid*), and state AI laws.